**Q: Which tools ship with the MYOB plugin for Claude? Exact names, please.**

The MYOB plugin for Claude, which is currently in beta, lists seven tools on its marketplace page:

- `myob_get_business_info`
- `myob_get_financial_year_dates`
- `myob_get_outstanding_customer_balances`
- `myob_get_outstanding_payables`
- `myob_get_profit_loss`
- `myob_get_sales_invoice_totals`
- `myob_get_standard_payment_terms`

Every one of the seven names begins with `myob_get_`, which fits the listing's description of MYOB MCP as a read-only view of MYOB Business numbers. Going by the names, the tools cover business information, financial year dates, outstanding customer balances, outstanding payables, profit and loss, sales invoice totals and standard payment terms.